Amara is exposing her garden center's stock check to an agent. In her codebase the function is called `inventory.check stock`, and she planned to leave the explanation blank because the name seemed obvious.

Neither choice fits a custom tool, the client-run kind of tool in Claude Managed Agents (beta, header `managed-agents-2026-04-01`). Its definition in `tools` on `POST /v1/agents` has four required fields. `type` is `"custom"`. `name` is unique and matches `^[a-zA-Z0-9_-]{1,128}$`, meaning 1 to 128 letters, digits, underscores and hyphens, with no dots or spaces. `description` cannot be empty, and the agent sees it when deciding whether to use the tool. `input_schema` is a JSON Schema with `type: "object"` and optional `properties` and `required`. Her corrected version:

```json
{
  "type": "custom",
  "name": "check_stock",
  "description": "Return how many units of a plant are in stock.",
  "input_schema": {
    "type": "object",
    "properties": {"plant": {"type": "string"}},
    "required": ["plant"]
  }
}
```